The Get Skill Usage endpoint of the Claude API (`GET /v1/organizations/analytics/skills`, beta) does not report usage immediately. Its data is typically available with a 1-day lag, and the lag varies by query. When a requested date is too recent, the error names the latest available day. Figures already returned may be revised by a few percent over the following days. The endpoint serves organizations on a Claude Enterprise plan and requires the `read:analytics` scope.